**Q: Three of our analysts each need Claude about one week a month. Could we buy one Claude Enterprise seat and keep reassigning it between them?**

That isn't what reassignment is for. On Claude Enterprise plans, moving a seat from one person to another is intended for ordinary team changes: someone joins, someone leaves, or someone changes roles. It isn't designed for rotating a single seat among several active users, which is what your three analysts would be doing.

A seat is assigned to one named individual, and only that individual may use it. When another person needs access, give them a seat of their own, so in your case each analyst should have one.